T. Rowe Price's portfolio managers and analysts were working with Claude and Claude Cowork on fundamental research, and its developers were building investment tools with Claude Code, according to an article dated Sep 10, 2026. The article, "T. Rowe Price brings more of Claude to its investment process", appeared on Anthropic's Claude enterprise announcements page.